A grand jury subpoena is criminal, and it halts the triage workflow in Anthropic's claude-for-legal litigation-legal plugin. Claude is instructed to stop there, follow the escalation set out in `~/.claude/plugins/config/claude-for-legal/litigation-legal/CLAUDE.md`, and flag the matter for criminal counsel immediately. Grand-jury is one of five classification labels, alongside third-party-docs, third-party-depo, party and CID (civil investigative demand). This five-way classification and the stop rule belong to the `/subpoena-triage` skill.